A lab that wants a pipeline or a favored tool to be present in all later sessions only has to add it once: the pipeline is saved as a reusable skill, or the tool is attached through a connector, and subsequent sessions pick it up automatically. This is how Claude Science from Anthropic works. Alongside what the lab adds, the product ships with fully sourced indication dossiers plus an expanding collection of skills for building the case behind each program.